**`createmeta` and `editmeta` in Jira Cloud**

`GET /rest/api/3/issue/createmeta/{projectKey}/issuetypes/{typeId}` returns the required and available fields for one issue type, and the `jira-api` skill in Anthropic's anthropics/claude-tag-plugins repository says to read it before creating an issue. It is paginated, with an array under `.fields` whose entries look like this:

```
{key, name, required, schema, allowedValues}
```

The shorter path, `GET /rest/api/3/issue/createmeta/{projectKey}/issuetypes`, lists a project's issue types, also paginated, under `.issueTypes`. For an existing issue, `GET /rest/api/3/issue/{keyOrId}/editmeta` lists the editable fields and respects screen configuration.